Monday morning brings a nonprofit director a pile of weekend mail on top of last week's unfinished threads. Reading newest first, she can't tell who is stuck waiting on her.

Claude can triage her Outlook inbox through the Microsoft 365 connector, which she finds in Settings > Connectors in the Claude app. Triage here means sorting messages into tiers such as urgent, high priority and can-wait. She asks: "From my Outlook inbox, summarize any weekend emails I need to handle, any threads from last week that become urgent this week if ignored, and anyone blocked waiting for my response." Claude's answer might list items to answer today, items to handle this week and threads to batch later, and note which threads turn urgent by midweek if left alone on Monday.